**Q: Flashcard scheduling and weak-subject flags both live under "bar prep" in the law-student profile, correct?**

Only the second does. In the law-student plugin from Anthropic's claude-for-legal repository, the map shown by `/law-student:customize` puts weak-subject flagging under bar prep, together with which exam you are taking (UBE or state), the subjects in rotation and the MBE versus essay cadence. The flashcard Leitner bucket schedule belongs to the study workflow group, which also holds session length, exam forecast cadence and cold-call prep timing. A separate group, seed materials, tracks your study documents: casebook paths, prior outlines, graded essays, old exams, MBE sets, syllabi and papers.